Ingrid maintains deployment automation and wants her pipeline's service account added to a workspace. She plans to reuse the Admin API key that her other scripts carry.

That key won't work. In the Claude API's beta Organization endpoints, all five calls for service account workspace members require an OAuth access token with the `org:admin` scope, and Admin API keys are not accepted. The calls are:

```
GET    /v1/organizations/workspaces/{workspace_id}/service_accounts                        List
POST   /v1/organizations/workspaces/{workspace_id}/service_accounts                        Create
GET    /v1/organizations/workspaces/{workspace_id}/service_accounts/{service_account_id}   Get
POST   /v1/organizations/workspaces/{workspace_id}/service_accounts/{service_account_id}   Update
DELETE /v1/organizations/workspaces/{workspace_id}/service_accounts/{service_account_id}   Delete
```

The token can come from either of two places. One is a workload identity federation rule. The other is this command:

```
ant auth login --scope org:admin
```

With such a token, Ingrid sends the Create call, the `POST` without a service account ID in its path. The same token requirement holds even for the read-only List and Get calls.